**Namespaces added in `engine.create` (Claude Code mods)**

`engine.create` is where a Claude Code mod adds a namespace to the mods API. When a hook from another mod calls a method on that namespace, the `$` calls inside your method run in the calling hook's context until every hook on that event has returned. A relative path, for instance, resolves against that hook's working directory, and `$.prompt.submit` rejects while the turn waits on that hook. Calls the method makes afterward use your own mod's context.